**Q: If my AI model consumes Zoom Video SDK frames, can the video shown on screen use a different resolution from the one the model gets?**

Yes, and the Zoom Video SDK raw capture guide in the partner-built Zoom plugin of anthropics/knowledge-work-plugins suggests doing so as a performance tip. Subscribe to the raw data pipe at a lower resolution, 360P, for AI processing. Display the video at a higher resolution, 720P, through the Canvas API, which the guide describes as the easier way to render video.

```cpp
// Lower resolution for AI processing
pipe->subscribe(ZoomVideoSDKResolution_360P, aiDelegate);

// Higher resolution for display (Canvas API)
user->GetVideoCanvas()->subscribeWithView(hwnd, aspect, ZoomVideoSDKResolution_720P);
```

A 360p YUV420 frame is 345,600 bytes, against 1,382,400 bytes at 720p.